`routes/api/users.js` is the sample API route in the Zoom plugin's S2S (Server-to-Server) OAuth with Redis example. It sets `ZOOM_API_BASE` to `https://api.zoom.us/v2`, calls `/users` to list users and `/users/{userId}` to fetch one. A failed call returns the upstream status code, or 500 when there is none, with a message and the error data:

```javascript
res.status(error.response?.status || 500).json({
  message: 'Failed to list users',
  error: error.response?.data || error.message
});
```